**Showing a download label for a generated document**

A user interface might list a Skill-generated file with its name and byte count before anyone clicks to download it. After Claude runs an Agent Skill through the Messages API, the application holds the file's `file_id`. Passing that ID to the Files API metadata call returns an object with `filename` and `size_bytes`. The Python SDK method for this lookup is `client.files.retrieve_metadata`.

```python
meta = client.files.retrieve_metadata(file_id=file_id)
label = f"{meta.filename} ({meta.size_bytes} bytes)"
```